A developer at an airline connects Claude to a crew-scheduling server through an MCP tunnel in Claude Enterprise. Her plain `openssl` output is a labeled, uppercase string full of colons, and she has been cleaning it up by hand in a text editor before comparing it with the tunnel's page.

The fingerprint commands for the tunnel's certificate authority (CA), for Helm, Docker Compose and your own server certificate, all end in a pipeline that does this cleanup. The Docker Compose version, run in the deployment directory (on the first host if hosts were added), shows it:

```bash
sudo cat data/ca.crt | openssl x509 -noout -fingerprint -sha256 | cut -d= -f2 | tr -d : | tr A-F a-f
```

`cut -d= -f2` drops the label, `tr -d :` removes the colons, and `tr A-F a-f` lowercases the digits. The 64 remaining hexadecimal characters identify the install's CA under **Certificates**. Releases before 3.0.0 get the fingerprint from the Anthropic account team.